After a morning spent on a copyright takedown for one client, an associate at a small firm needs to turn to a patent question for another without the two mixing. The ip-legal plugin in Anthropic's claude-for-legal repository changes the working matter like this:

```
/ip-legal:matter-workspace switch novacorp-fto
```

The argument is the slug, the matter's lowercase, hyphenated name. The plugin first checks that `matters/<slug>/matter.md` exists; if the file is missing, it offers `/ip-legal:matter-workspace new <slug>` instead. Next it edits the `Active matter:` line in the practice-level CLAUDE.md so that it reads `Active matter: novacorp-fto`. That line is the single source of truth for which matter is active. Finally the associate is shown the summary from matter.md, which lets them confirm they landed on the right client before any work begins.